**Reviewing a build before members receive it**

A plugin can look clean in the Plugins API list while a newer, unserved build has never been examined by your security job. The list's `reach` and `content_scan` fields cover just the version being served in the Claude Enterprise organization. Even that `reach` deserves caution for an older version, since the stored value may be lower than the real reach. To find unserved builds, call `GET /v1/organizations/plugins/{plugin_id}/versions` whenever a plugin's `latest_version_id` and `served_version_id` are different.